**Seeing edits and a rewind live in your editor (Claude Agent SDK)**

To watch doc comments appear in a file and then vanish again, open `utils.py` or `utils.ts` in an editor before starting the Claude Agent SDK's file checkpointing example. The agent's additions show up in real time, and choosing to rewind reverts them. Work from the directory containing that utility file, with the SDK installed and the script saved beside it. The Python version starts with:

```bash
python try_checkpointing.py
```

For TypeScript, the command is:

```bash
npx tsx try_checkpointing.ts
```